An events platform already documents its Java classes with Swagger annotations for its own REST API. One developer then adds Jackson annotations to the same classes so that Claude can fill them from venue emails. Some fields now carry annotations from both libraries that set the same thing, and the team is unsure which value ends up in the request.

For structured outputs, the Claude Java SDK derives a JSON schema from the class and accepts both families: Jackson Databind annotations such as `@JsonPropertyDescription`, and Swagger Core (OpenAPI 3) annotations `@Schema` and `@ArraySchema`. When one of each sets the same schema field, the Jackson annotation wins.

The rule concerns only the overlap, so the two can be combined where they set different schema fields:

```java
@JsonPropertyDescription("The day the event opens")
@Schema(format = "date")
public String startDate;
```

Where they collide, the Jackson annotation is the one to edit.